A validation rule in a logistics firm's sync service flags the `#all-hands` record as corrupt, because its workspace identifier starts with `E` and matches none of the firm's Slack workspaces.

The record is valid. The firm uses a Slack Enterprise Grid, which groups several workspaces under one company. In the Claude Tag API (beta, Claude Enterprise organizations only), a channel shared with a whole Grid can be stored under the Grid's own Slack ID instead of a workspace's ID. That value is the Slack org ID, it starts with `E`, and it appears as the channel's `slack.workspace_id` (`slack.workspaceId` in Java, `slack.workspaceID` in PHP, `Slack.WorkspaceID` in C# and Go).

The rule should accept the org ID as a legitimate value. To fetch all the channels stored this way, the service calls List Slack Channels with the Grid's ID as `slack_workspace_id`.